**Q: Is there a Zoom Phone call that blocks a number for every extension at once? And where do I find the account's blocking statistics?**

Both are in the Inbound Blocked List tag of the Zoom Phone API, on related paths. To mark a phone number as blocked for all extensions, use the operation `MarkPhoneNumberAsBlockedForAllExtensions`:

```
PATCH /phone/inbound_blocked/extension_rules/statistics/blocked_for_all
```

An account's inbound blocked statistics live one level up, at `/phone/inbound_blocked/extension_rules/statistics`. GET lists them (`ListAccountLevelInboundBlockedStatistics`) and DELETE deletes them (`DeleteAccountLevelInboundBlockedStatistics`). These operations are recorded in the Phone reference of the partner-built Zoom plugin for Claude in anthropics/knowledge-work-plugins, with paths relative to `https://api.zoom.us/v2`.